# Worked example: what the HIPAA configuration changes for Claude Code and Cowork

Take an organization on a HIPAA-ready Claude Enterprise plan. Its Primary Owner has activated HIPAA compliance under "Data and privacy" and accepted Anthropic's Business Associate Agreement (BAA), with the acceptance dated after December 2, 2025. Members use chat, Claude Code in the terminal and Cowork in Claude Desktop. The last two are local mode sessions, which run on a member's own computer.

**Stage one: activation and acceptance only.** Projects in chat are covered as Eligible Services, the BAA's name for covered features, because the acceptance date meets the condition. Claude Code (local mode) and Claude Cowork (local mode) are not covered yet. They need one more action from the Primary Owner.

**Stage two: the HIPAA configuration is applied.** The Primary Owner applies this organization setting to both Claude Code (local mode) and Claude Cowork (local mode). Both products now come under the BAA, and members can use the models that Anthropic designates as Covered Models in each of them. The status of projects stays the same: coverage applies to projects in chat only, and projects in other products remain uncovered even though members may be able to open them.

**A variation: zero data retention (ZDR).** Suppose the same organization has ZDR for Claude Code. Applying the HIPAA configuration does not lift that restriction, and Claude Code can't use Covered Models for as long as ZDR for Claude Code is in place. The one exception is when Anthropic has expressly authorized it for this organization.